**`~/Library/Containers` and `~/Library/Group Containers` in Claude Code searches**

`~/Library/Containers` and `~/Library/Group Containers` are two macOS folders that Claude Code began skipping in version 2.1.333. The skip covers Claude's `find` and `grep` commands, and also the Grep and Glob tools in the Code tab of the desktop app. It is conditional: the folders are passed over when the search begins from a directory above them. Claude Code is Anthropic's agentic coding tool, and this change is specific to its macOS behavior.